The Usage and Cost Analytics API (beta) on Claude Platform serves both Claude Console and Claude Enterprise organizations, with different credentials for each. A Console organization authenticates with an Admin API key (`sk-ant-admin...`) or with an `org:admin` OAuth token. A Claude Enterprise organization authenticates with a `read:analytics` key.